One overall finding is sometimes too coarse, for instance when only part of the messages in a Safety Case broke policy. Enterprise Frontier Safeguards (beta) lets your response file rule on messages separately, and you can cover as many or as few as you judged. Identify each by an `item_id` from that Safety Case, used once, and give it a `determination`. For a `violation`, adding `policy_category` is optional. To skip per-message rulings, leave the list out, because `null` is not allowed. The list is named `verdicts`.